**Q: Who holds the line while my ten-minute build runs? With async tools on the Claude Messages API, I pictured the model sitting there polling.**

Your application does all of the waiting. After you answer the slow call with a `tool_result` whose `status` is `"running"`, Claude (for example `claude-opus-5-6`) calls the `wait` tool when it has nothing else to do or say. `wait` is a tool that you declare in `tools`, and your code answers it. You leave that call unanswered until the build's result is ready, and then you send the next request with a result for `wait` and the build's outcome. No request is open between the response that contains the `wait` call and that next request.